**Starting a conversation works, continuing it does not**

Singers in a karaoke app open a chat with the song-picking agent, and the session starts fine. Their first request is then refused. The backend's role was allowed `CreateSession` and the read actions.

Claude Platform on AWS treats writes into an existing session as updates, so the role lacks the IAM action `aws-external-anthropic:UpdateSession`. It authorizes these routes:

```text
POST   /v1/sessions/{id}
POST   /v1/sessions/{id}/events
POST   /v1/sessions/{id}/resources
POST   /v1/sessions/{id}/resources/{id}
DELETE /v1/sessions/{id}/resources/{id}
POST   /v1/sessions/{id}/threads/{id}/archive
```

Allowing it lets the backend send events, and also update the session, add, change or delete resources, and archive threads. Deny rules follow the action name rather than the HTTP method or path: denying `aws-external-anthropic:Create*`, `Delete*` or `Archive*` still allows sending events, adding or deleting resources, and archiving threads.